**"Never do this" in CLAUDE.md**

A "Never do this" line in CLAUDE.md is the wrong tool for something that absolutely must not happen, Anthropic said in its June 18, 2026 article "Steering Claude Code." By Anthropic's account, Claude follows such an instruction most of the time, but it can fail to do so under pressure, in a long session or an ambiguous situation, or because of a prompt injection in a file accessed during the task. A real guardrail has to be deterministic, and Claude Code's enforcement methods are hooks and permissions.